**Our company sends all AI traffic through Amazon Bedrock, and nobody here has a Claude login. Does that rule out the Claude add-in for Outlook?**

No. Claude for Outlook, the add-in that brings Claude into your Outlook inbox and calendar, can be used without Claude accounts when your organization routes API traffic through Amazon Bedrock, Google Cloud Vertex AI, Microsoft Foundry, or an internal LLM gateway. It is the same gateway pattern that Claude Code uses, and the add-in is generally available over this kind of connection.

Check the models first: on these third-party platforms, Claude for Outlook supports Claude Opus 4.7 and later and Claude Sonnet 5 and later, and earlier generations are not available in Outlook there.